**Upgrading from the old Python-only code execution tool**

*I'm fairly new and inherited a service whose Claude API requests contain `code_execution_20250522`. My lead said to "upgrade it." What do I actually change?*

You change the tool type in your API requests. The code execution tool lets Claude run code in a sandboxed container, and `code_execution_20250522` is its legacy, Python-only version. Replace that string with a current one:

```diff
- "type": "code_execution_20250522"
+ "type": "code_execution_20250825"
```

A later version also works: `code_execution_20260120` or the latest, `code_execution_20260521`. If the service parses responses programmatically, review that code too, because current versions send new response types for Bash and file operations in place of the old Python execution blocks.